**Worked example: matching podcast tasks to the Riverside connector**

Suppose a podcaster records a weekly show in Riverside and has connected it to Claude through the Claude marketplace. She wants to pull a guest's remark from an earlier episode, tidy the sound, brand the result and post it. Each wish can be checked against what the Riverside listing says Claude can do.

**Finding the remark.** With Riverside connected, Claude has access to her transcripts and can understand what is in her recordings. The listing states that Claude can find any moment across her episodes and cut clips.

**Working on the sound.** Audio cleanup is among the listed abilities. The connector's audio and media tools include `editing_apply_smart_mutes` and `editing_insert_audio`. If she wants stock material, the matching names are `editing_get_stock_music`, `editing_get_stock_media` and `editing_insert_stock_media`, and there is also `editing_insert_media_as_scene`.

**Adding captions and branding.** The listing says Claude can add both. Tool names in this area include `editing_get_brand`, `editing_apply_brand` and `editing_get_captions_presets`. For framing there are `editing_get_layout` and `editing_apply_smart_layout`. To put the guest's name or other text on screen, the related tools are `editing_add_lower_third`, `editing_add_text_overlay` and `editing_insert_overlay`.

**Writing and posting.** According to the listing, Claude can draft show notes and social posts, then publish to her channels.

All of her requests fall within the scope given for the connector, which is to prep, edit, clip and publish videos and podcasts made on Riverside, an end-to-end platform for creating both.